**A name or an ID: picking the right skill reference**

An agent that works on Excel, PowerPoint, Word or PDF files needs only a skill name, such as `xlsx`. An agent that relies on a skill your organization built through the Skills API needs that skill's ID, and `version` may be added. In Claude Managed Agents (beta) with the TypeScript SDK:

```ts
const agent = await client.beta.agents.create(
  {
    name: "Financial Agent",
    model: "claude-opus-5-6",
    system: "You are a financial analysis agent.",
    skills: [
      { type: "anthropic", skill_id: "xlsx" },
      { type: "custom", skill_id: "skill_abc123", version: "latest" },
    ],
  }
);
```

The first entry is a pre-built Anthropic skill, and the second is a custom skill.